`[sdk]`, `[mcp]` and `[examples]` are the three extras of the `commerce-common` package in Anthropic's anthropics/commerce-agents repository. `[sdk]` installs the optional dependencies of `agent_sdk.py`, and `[mcp]` installs those of `mcp_server.py`. `[examples]` adds what the example hosts import. Test tools are handled in a file rather than through these extras: `requirements-dev.txt` pins them.